`x-api-key` is the header that carries a Compliance Access Key or an Admin API key on Compliance API requests. Organizations holding either key send their calls to `https://api.anthropic.com`, on paths under `/v1/compliance/*`, and include `anthropic-version` on every request. In cURL the two headers look like this:

```bash
-H "x-api-key: $ANTHROPIC_COMPLIANCE_ACCESS_KEY" \
-H "anthropic-version: 2026-10-21"
```

Claude Platform on AWS and Claude Models on Google Cloud (Anthropic managed) organizations don't create these keys.